**What does "the human in the loop" mean in the AI Fluency for students course, and do I do anything concrete with the idea?**

In this Claude Academy course, being "the human in the loop" means keeping your agency, judgment, and responsibility while you work thoughtfully with AI systems. The course emphasizes that role for students. On the concrete side, you learn to create a personal AI collaboration policy. The final section, "Conclusion & badge", is where you develop personal commitments for responsible AI collaboration and for maintaining your agency.